`CLAUDE_CODE_WEB_SEARCH_MODEL` is an environment variable that Anthropic added in Claude Code 2.1.349. It chooses the model for two linked jobs in Claude Code, the agentic coding tool that runs in the terminal: running web searches and summarizing the results that those searches return. One variable covers both the search step and the summary step.